Dana, an engineer, belongs to her company's research Claude organization. One morning Claude can't open a SharePoint deck for her, although her own Owner never restricted its tag. The sales division runs a separate Claude organization, and both are connected to the same Microsoft Entra tenant.

Sensitivity label blocking, in beta for Enterprise plans, explains this. It stops Claude from working with content that has chosen Microsoft Purview sensitivity labels. In Anthropic's Microsoft 365 connector, the block applies to everyone who uses the connector with a work or school account from the connected tenant, including people outside the Claude organization that chose the labels. When two Claude organizations connect to one tenant, the connector blocks the labels that either of them chose.

Dana should check the deck's label and ask the sales organization's Owner whether it is on their list.